**Which views does the Airtable plugin listing say people and agents can share?**

Five: grid, kanban, calendar, gallery and timeline. The listing for the Airtable plugin in the Claude plugin marketplace on claude.com calls these "multiplayer visual surfaces" and says that humans and agents share them. In the listing's account, Airtable combines these surfaces with structured data, so the product holds the data and also presents it in layouts that people and agents both use. The plugin's part, per the same listing, includes making Claude fluent in sharing UI for collaboration.